**Why would repeating a create tell me anything?**

*I'm new to Claude Platform's Plugins API. A colleague says that after a `502` on Create a plugin I should just post it a second time "as a test." How is that a test?*

Names make it work. A marketplace normally contains only one plugin with a given name, so the second request collides with the first attempt's plugin if that attempt stored one. When the repeat succeeds, the name was free, and the first attempt almost certainly stored nothing. Continue with the successful response. When the repeat returns `409 plugin_name_taken`, a plugin with that name exists, and you need to inspect it to learn whether you made it. This reasoning covers Create a plugin only. A repeated Create a version upload can store a second identical version.